Signing out from a Claude Code background session reaches every session on the computer. Stored MCP (Model Context Protocol) logins and plugin secrets are deleted too, and the background session itself ends. This matches what happens in a terminal, and it began with Claude Code 2.1.323 on November 12, 2026. In earlier versions, the command responsible, `/logout`, did nothing when used in a background session.